**Merged the shared rules, now what?**

Theo has just merged company-wide review rules into `claude-config` and can't tell whether they reach other repositories. The file is a Claude Approvals organization policy, a `.claude/approvals.yml` whose rules apply across a GitHub organization in repositories that have the Claude GitHub App installed. He should test it first and enforce it second.

For the test, he picks a repository with no policy file of its own, opens a pull request that changes a file the rules match, and looks for the **Claude Approvals** check.

Enforcement takes two more steps. In `claude-config`, he deletes the `mode: observe` line if the file has one; while that line is there, the check shows what the rules would decide. Then he requires the check in each repository that the rules match.